**1,536 characters for skill descriptions in Claude Code**

A skill description could take up 1,536 characters in the listing after Claude Code 2.1.105 shipped on April 13, 2026, compared with 250 characters before. Truncation could still occur, and the same version began warning about truncated descriptions when Claude Code started. The raised number was the listing cap for skill descriptions.